# What `@JsonProperty` can and cannot do in Claude Java SDK structured outputs

Jackson's `@JsonProperty` controls whether a member reaches the JSON schema that the Claude Java SDK derives from a class for structured outputs, the feature that shapes Claude's response to a schema. It has two effective uses and one setting that is ignored.

```java
static class Ticket {
    @JsonProperty
    private String seat;

    @JsonProperty(required = false)
    public String gate;
}
```

**It can include a non-`public` member.** `seat` is `private`, so the SDK would skip it by default. The annotation brings a non-`public` field or getter into the schema.

**It can mark an unusually named getter.** For a getter whose name departs from the convention of `getMyValue()`, annotate the method with `@JsonProperty`.

**It cannot make a property optional.** The SDK disregards the `false` on `gate`. Class-derived schemas list all properties as required, so `gate` is as mandatory as `seat`.

**Leaving it off can break validation.** Each class has to produce at least one property. A class made only of non-`public` members, none annotated with `@JsonProperty`, produces none and fails. An empty class fails too, and so does one whose `public` members all carry `@JsonIgnore`. A `Map` field causes the error by producing an empty `"properties"` field.

**Constraints belong to another library.** Jackson Databind annotations cover descriptions, inclusion and exclusion. For type-specific constraints the SDK reads Swagger Core (OpenAPI 3) `@Schema` and `@ArraySchema`. Where annotations from both libraries set one schema field, the SDK uses the Jackson annotation.